**Returning `thinking` blocks unchanged on Claude Fable 5.2**

Every `thinking` block, the part of a response that holds the model's reasoning, goes back to Claude Fable 5.2 unmodified on each turn of a Messages API conversation. Empty blocks are covered by the same rule. The blocks help only a model that can read them, and Claude Fable 5.1 can't: if a router or fallback moves the conversation there, expect Claude Fable 5.1 to run without Claude Fable 5.2's blocks.